Cox Communications was able to embrace AI early because of groundwork in data and machine learning, according to its president, Mark Greatrex. In Anthropic's June 25, 2026 Q&A, he recalled that when he arrived as chief marketing and sales officer, the company had a big focus on data, marketing and sales science, and ROI (return on investment). Cox then applied machine learning to network management, to real-time decisioning for revenue growth, and to retention.